**Q: I think in words and characters, not tokens. What fits in one Claude Mythos 5.2 request, and may I mix in diagrams?**

Claude Mythos 5.2 has a context window of 1M tokens. On the current tokenizer, which was introduced with Claude Opus 4.7, that equals roughly 555k words or 2.5M Unicode characters. Both numbers are approximations.

Be careful with estimates carried over from older projects. Models before Claude Opus 4.7 fit about 750k words in 1M tokens, so a sizing rule from that period overstates how much text fits now.

Diagrams are fine as input, since Claude Mythos 5.2 accepts both text and images. Its output is text only, so it can describe a diagram in words but does not return an image.